# The life of a thinking block on Claude Fable 5.2 and Claude Mythos 5.2

A `thinking` block is a piece of Messages API response content that the client stores and sends back. Four stages decide what becomes of it.

**It is shown.** Claude Fable 5.2 puts its between-tool narration, which Claude Opus 5 returned as `text` blocks, into progress-update `thinking` blocks, with one at most before each tool call. To display them, set `thinking.display` to `"updates"` (beta) for narration without reasoning, or to `"summarized"` for both. Then render the non-empty blocks between `tool_use` blocks.

**It is returned.** Claude Mythos 5.2 blocks go back unmodified on every turn, and empty ones go too. They are tied to an account: the API drops blocks that a different account produced, so replays belong on the original account or a linked one.

**Its history must hold still.** Code that constructs `messages` itself should run the edited-turns test against `claude-mythos-5-2`, resolve all `prefix_binding_mismatch` entries, and only ever append. Appending has a second benefit, a warm prompt cache. On Claude Fable 5.2 a cache read costs $0.20 USD per million tokens, against $0.50 USD on Claude Opus 5, and both models share a 512-token caching minimum.

**It may meet another model.** Direction matters here. Claude Fable 5.2 reads blocks written by Claude Opus 5, so a conversation going from `claude-opus-5` to `claude-fable-5-2` keeps its reasoning. Claude Opus 5 cannot read Claude Fable 5.2's blocks. After a switch that way, the API strips them before they reach the model and charges nothing for them. The request still succeeds, and the following turns proceed without that reasoning.